**Q: Our builds fan out into lots of child jobs. How does the final breakdown chart in claude-tag-oncall avoid adding up to far more than the elapsed time?**

Parallel work such as fan-out child jobs is drawn as a separate bar underneath and is never added into the main one. The last chart of the time chart in Anthropic's claude-tag-oncall plugin, "where the time went", shows the time buckets as one bar that partitions the window and sums to about 100%. Unaccounted time is drawn, not hidden. Every segment is labelled with its percentage, and 0% buckets are named in the caption instead of drawn. The caption lists every bucket's share, and the verdict must be entailed by this breakdown.